Extra requests to Claude can expose fabricated or context-contradicting text in two ways. One option is to rerun a prompt unchanged several times and lay the answers side by side; places where they disagree could be hallucinations. That comparison is called best-of-N verification. The other option is to hand Claude what it wrote before, inside a new prompt, and ask it to check or build on those statements, which can catch and correct inconsistencies. This second approach goes by the name iterative refinement. Both count as advanced methods, and both reduce errors without guaranteeing a correct result.